A new operations manager joins a behavioral health clinic and hears conflicting stories. One coworker says that the previous owner finished setting up Claude for patient records, while another remembers the process stalling halfway.

The HIPAA Compliance section of Claude's organization settings, under Data and privacy, settles it. A checkmark there confirms that the Enterprise organization has been configured to process protected health information (PHI) through Claude in accordance with HIPAA. If there is no checkmark, the organization isn't enabled.

The checkmark has a limit: it doesn't mean that Claude Code or Cowork falls under the Business Associate Agreement (BAA). For that, the Primary Owner must also apply the HIPAA configuration to Claude Code (local mode) and Cowork (local mode), which is currently available only to organizations with an Anthropic account team.